Priya builds internal tools at a logistics company. She likes how Claude Code works through a task on its own, and she wants the same behavior inside her dispatch dashboard, where her program decides what the agent may touch and how much it may spend. She has been sketching her own loop that sends a prompt, runs whatever tool is requested and sends the result back.

The Claude Agent SDK fits this need. It embeds Claude Code's autonomous agent loop in a developer's own application, so Priya does not have to write that cycle herself. The SDK is a standalone package, available for TypeScript and Python, and it gives programmatic control over four things: tools, permissions, cost limits and output. Her dashboard starts the agent, sets those controls in code and reads the stream of messages that the SDK yields as the loop runs.